# Why long thinking ends in `504` errors behind a Claude apps gateway

A Claude apps gateway sends Claude Code's requests to an upstream, the model provider configured in `gateway.yaml`. This passage covers upstreams other than `provider: anthropic`, which has a separate procedure.

The failure has two phases. In the first, Claude Code opens a stream and receives the first response event, `message_start`. While Claude thinks, the stream carries only keepalive pings. With default settings, Claude Code ends such a stream after about 12.5 minutes, and the proxy in front of the gateway records one or two requests of roughly that length.

In the second phase, Claude Code re-sends the request without streaming and then retries. A slow reply to one of these requests runs into the proxy's timeout, which explains the run of `504` errors that follows the long requests.

Because the proxy emits the `504`, lengthening its timeout looks like the remedy. That change alone is insufficient. Claude Code has its own wait for a reply, 300 seconds by default, and a request without streaming still fails when the reply takes longer. The fix addresses the first phase: raise `CLAUDE_STREAM_IDLE_TIMEOUT_MS` in a gateway policy so that the stream stays open through the thinking pause.

The symptoms differ where developers have already set `CLAUDE_CODE_DISABLE_NONSTREAMING_FALLBACK` to `1`. No requests without streaming appear, and the turn ends with this message:

```text
API Error: Stream idle timeout - no chunks received
```

Raising `CLAUDE_STREAM_IDLE_TIMEOUT_MS` resolves this variant too.